**Q: How do I describe one of my functions to Claude so it can call it through the API?**

Add a tool definition to the `tools` list of your Claude API request. Each definition is an object with three fields: `name` identifies the tool, `description` tells Claude what it does, and `input_schema` spells out the inputs. This Python example defines a tool that texts a user:

```python
tools = [
    {
        "name": "send_text_to_user",
        "description": "Sends a text message to a user",
        "input_schema": {
            "type": "object",
            "properties": {
                "text": {
                    "type": "string",
                    "description": "The piece of text to be sent to the user via text message",
                },
            },
            "required": ["text"],
        },
    },
]
```

Inside `input_schema`, `properties` lists each input with its type and description, and `required` names the mandatory ones, here `text`. Pass the list as `tools=tools` in `client.messages.create`.